**Customer-managed keys on a workspace with customer-owned storage**

A customer-managed key, once attached to a Claude Platform workspace, stays attached: the action is permanent. When the workspace also uses customer-owned storage under Enterprise Frontier Safeguards (beta), which keeps Sealed Safety Data in a bucket in your cloud account, the Google Cloud Storage bucket already has an encryption key of its own. Use a different key for the workspace than the one that belongs to the bucket.